A veterinary nurse is arranging a week away in Europe for six friends and a dog. She needs enough bedrooms, a price everyone can split and a clear answer on whether animals are welcome. With the Novasol plugin from the Claude marketplace, which searches European holiday homes, she tells Claude five things: where she wants to go, when, how many guests, her budget and any must-have features. According to the listing, the result is a ranked carousel, meaning an ordered row of property cards, of homes that match. The carousel shows names, locations, prices, review scores, bedroom counts and pet policies. Those last two details speak directly to her group, since she can check sleeping space and the rules on the dog while comparing prices.